No single canonical pattern for organizing Model Context Protocol (MCP) primitives (Tools, Resources, Prompts, Tasks) is being chosen early. Requirements are written down from three kinds of participants, namely clients, servers and gateways, while reference extensions try out different organization strategies, and the resulting recommendations go into the SEP process for protocol changes. This way of working is the stated mission of the MCP Progressive Disclosure Working Group.